**`sessions.events.stream` comes before `sessions.events.list`**

`sessions.events.stream(session.id)` opens the live event feed of a Claude Managed Agents session, and in the async Python SDK (beta sessions API) it is entered with `async with await`. Open it first on every connect and reconnect, and read the history with `sessions.events.list(session.id)` inside that block. With this order no event can fall between the history and the live feed. `track` stands for your event handler.

```python
sessions = AsyncAnthropic(max_retries=10).beta.sessions

async with await sessions.events.stream(session.id) as stream:
    async for event in sessions.events.list(session.id):
        track(event)
    async for event in stream:
        track(event)
```